**Q: How do I see which session is eating the disk, and what's safe to clean? Docker Compose, self-hosted Claude Managed Agents.**

This command lists the size of each volume:

```
docker system df -v
```

Keep an eye on that disk. Session volumes have no size limit and sit on the same disk as the database, so they can fill it and stop the database. Free space when it runs low.

The cleanup to avoid is `docker volume prune --all`. Never run it on the Docker host. A sandbox stops when its session is idle, but the session is still live and its next sandbox expects the same files. That command deletes the files of live sessions that are between turns.